# Email thread: three proposed edits to our Claude Opus 4.6 and Opus 5.5 requests

**From Priya:** I'm reviewing our Messages API spend. The chat service on Claude Opus 4.6 sends `thinking` as `{"type": "adaptive", "display": "summarized"}`. If we switch `display` to `"omitted"`, do we pay less?

**From Tomas:** No. `display` only selects the text that goes inside the thinking blocks. Opus 4.6 generates the same thing, the bill is the same, and the signature on the block is unaffected. There is a different benefit, though. We stream, and under `"omitted"` the stream carries no thinking text, so the answer starts sooner:

```json
{"thinking": {"type": "adaptive", "display": "omitted"}}
```

**From Priya:** What would our debug panel show after that? It prints the reasoning blocks.

**From Tomas:** Nothing, since those blocks arrive empty under `"omitted"`. They are also empty under the beta value `"updates"`. `"summarized"` fills them with summary text, and the beta value `"titles"` gives zero or more thinking titles, provided the response is streamed. The value may differ from one request to the next, so debug traffic can stay on `"summarized"`. Whichever we send, a turn where Claude skips thinking has no block at all, and the panel has to cope with that.

**From Priya:** Last one. The report job on Claude Opus 5.5 leaves `thinking` out. Someone wants to add `{"type": "adaptive"}` for clarity. Does that disturb caching?

**From Tomas:** It doesn't. Opus 5.5 thinks by default, and on such a model the explicit value equals omitting the field, in behavior and in caching. The Opus 4.6 service is different: its thinking is off without the field, so there the value has to stay.